# How to buy a partner product through Claude Marketplace

Claude Marketplace is the place where teams find partner tools and services that help them get more from Claude. These steps reflect what Anthropic stated on November 4, 2026, and use two products announced that day as illustrations.

1. **Browse the listings.** All of the marketplace's agents and products can be browsed there.

2. **Match a listing to the problem.** An IT or security team troubled by missing patches might look at Tanium Cloud, which gives real-time visibility and control across endpoints (the devices an organization runs) and helps find and fix vulnerabilities, misconfigurations and missing patches. An engineering team with agents in production might instead look at Datadog Agent Observability. That product traces agent execution through tools and services, surfaces production patterns and recommends fixes, which helps teams improve agent quality, performance and cost efficiency.

3. **Consider whether committed spend applies.** Eligible enterprise customers can apply a portion of their committed Anthropic spend toward the partner solutions. The offer depends on eligibility and concerns only a portion of the commitment.

4. **Note that existing platforms count too.** One commitment can be used across Claude and partner products whether the customer is buying something new or expanding with a platform already in use. An eligible enterprise that already works with Datadog and one buying Tanium Cloud for the first time are therefore both in situations Anthropic describes.

5. **Request to buy.** A buyer can make the request from any listing on the marketplace.